Contract preparation is covered by four tools in one Claude marketplace plugin, and each name states an action. Creating NSW contract orders corresponds to `contract_prep__create_nsw_contract_orders`, getting applicable certificates to `contract_prep__get_applicable_certificates`, ordering certificates to `contract_prep__order_certificates`, and updating front pages to `contract_prep__update_front_pages`. The shared `contract_prep__` prefix marks them as a set within InfoTrack, the plugin for legal, property and compliance searches in Australia.